A tie in a measured latency search means that the test chosen for a difference in seconds can't separate two or more configurations, each a combination of model, effort and thinking for a Claude API workload. Three criteria settle it, applied in a fixed order. Higher quality on the eval is considered first. Lower cost comes second, and fewer changes from the baseline, which is the current setup, comes third.